**Q: What does Claude Code do when an MCP server needs something from me partway through a tool call, like broader OAuth permissions or a step in the browser?**

Claude Code 2.1.288, released October 2, 2026, covered both situations.

When an MCP server asks for more OAuth scope during a tool call, Claude Code shows a re-authenticate prompt, which that release added.

URL prompts are the second case: an MCP server gives you a URL, for example to sign in. Some servers can't report when you're done. For those servers, 2.1.288 changed the prompt to wait for "I'm done, continue" before the tool call continues, so you can finish in the browser first. Complete the browser step, then choose "I'm done, continue".